Hold-mode dictation in Claude Code shows your speech dimmed in the prompt until the transcript is finalized. The text is inserted at the cursor position, and the cursor stays at the end of it. Hold `Space` again to append, or move the cursor first to insert speech elsewhere. During recording the prompt cursor becomes a bar that rises and falls with the microphone level, unless `prefersReducedMotion` is turned on.

```
> refactor the auth middleware to ▮
  # hold space, speak "use the new token validation helper"
> refactor the auth middleware to use the new token validation helper▮
```